**How is `programs` structured when I retrieve a user profile from the Claude API? Is it a list?**

It is an object. The example response of the Get User Profile endpoint (`GET /v1/user_profiles/{user_profile_id}`, in the beta part of the Claude API reference) gives `programs` two entries, `cyber` and `efs`:

```json
"programs": {
  "cyber": {
    "requirements": null,
    "status": "active",
    "tiers": {
      "a": { "status": "inactive" },
      "b": { "status": "inactive" },
      "c": { "status": "inactive" }
    }
  },
  "efs": null
}
```

The `cyber` entry contains `requirements`, `status` and `tiers`. Tiers `a`, `b` and `c` each have a `status` of their own, which is `"inactive"` for all three here even though the `cyber` status is `"active"`. The `efs` entry is null.